**Q: My vendor invoices sit on my laptop, the bills arrive in Gmail, and prices are on vendor websites. Do I need three separate Claude conversations?**

One task in the Claude desktop app can cover all three. The desktop app lets a single task draw on your local files, your connectors (links to tools such as Gmail), and the web together. Uploads and connectors already work everywhere you use Claude. On the desktop they combine with Claude's ability to view, edit, and save files directly on your computer.

A prompt for your case would be: "Compare the invoices in my Vendors folder against the bills in Gmail, then check each vendor's website for current pricing."